"Building agents: When to fold subagents into your main agent loop" is an Anthropic article by Diane Sarkis dated October 22, 2026. It said Anthropic had recently released a set of Claude API skills able to help with most of the work of migrating a multi-agent system to a single agent loop, meaning one model and one context window running an open-ended tool loop. The article listed four of them: `/claude-api build-eval`, `/claude-api prompt-audit`, `/claude-api hillclimb` and `/claude-api cost-optimize`.